A used-car listing tool works well when dealers upload 15 photos of a vehicle, each 4,000 px wide. When a dealer uploads 30 photos from the same camera, the call fails with an `invalid_request_error` that mentions "many-image requests".

This is a Claude API rule tied to image count. Once a single request contains more than 20 images, a stricter per-image dimension limit applies to every image in that request, including the first 20. Images over that limit are rejected, and the error message states the current limit in pixels.

Two approaches stay under the limit on all platforms. The tool can resize each photo so that neither width nor height exceeds 3,000 px, which keeps all 30 in one request. Alternatively, it can keep each request to 20 or fewer image and document blocks, for example by splitting the listing into two requests of 15 photos.